**Briefing: What KPMG Said It Was Building with Claude (November 2026)**

*Background.* KPMG is a professional services firm that provides audit, tax, and advisory services, with more than 276,000 employees in 138 countries and territories. Todd Lohr, KPMG US Vice Chair and Head of Client Technology & Innovation, gave an interview that Anthropic published on November 23, 2026. Its last question was what KPMG was building with Claude next. His answer covered work already under way and a forecast.

*Business lines.* Lohr said KPMG had already begun putting Claude to work to build "AI-native ways of working" in its business, and he named tax and private equity as the specific areas. Earlier in the conversation he had explained that KPMG's tax business runs on a platform called Digital Gateway, and that with Claude integrated the firm had introduced Digital Gateway Powered by Claude.

*Cybersecurity.* According to Lohr, KPMG had also built frontier AI cybersecurity services. He described two steps. First, the firm was using Claude Mythos to look at vulnerabilities across the enterprise. Second, it was using AI to quickly patch those vulnerabilities and secure the enterprise against them.

*Forecast.* For the several months following the interview, Lohr predicted what he called an "acceleration effect." He reasoned that as AI lets organizations spot vulnerabilities and risks faster, AI will also grow more important for responding at the same speed. The prediction mirrors the two steps of KPMG's cyber work, in which finding a weakness is paired with fixing it.